**Getting the content of an eligibility list in TypeScript**

An eligibility list's content has its own endpoint, the list's path with `/content` appended: GET /v1/user_profiles/eligibility_lists/{eligibility_list_id}/content. Code written with the Anthropic TypeScript SDK receives a `Response` from this request. The beta method that makes it is named `download`, and it sits under `client.beta.userProfiles.eligibilityLists`, taking the ID of the wanted eligibility list first.

```ts
// GET /v1/user_profiles/eligibility_lists/{eligibility_list_id}/content
client.beta.userProfiles.eligibilityLists.download(eligibilityListID, { ...params })
```